"We need video calls in our app," a freelance contractor tells Claude, passing on a brief from a real estate agency. The brief does not say whether the agents want their ordinary Zoom meetings to appear in the app or a video experience built to their own design.

That ambiguity is the first thing the `/build-zoom-meeting-app` skill in the partner-built Zoom plugin for Claude resolves. Its workflow tells Claude to begin by confirming whether the user wants a Zoom meeting or a custom video session. If the user needs actual Zoom meetings, the second step routes the project to Zoom's Meeting SDK. Only in the third step does Claude pull in the relevant platform references.

For the contractor, this means answering the meeting-or-custom-session question first. If the agency confirms that it wants real Zoom meetings, the Meeting SDK is the path, followed by references for the platforms its app targets.